Agent Skills, the feature that packages instructions, metadata and optional resources for Claude to use when relevant, is not covered by zero data retention (ZDR) arrangements. Anthropic's standard data retention policy applies to it. Two kinds of data are retained under that policy: the Skill definitions themselves and the execution data from running the Skills.